**What storage housekeeping does the Claude memory tool leave to me?**

*About to ship our first agent, and I'd like to know which chores are ours before the disk fills up.*

The memory tool is client-side: Claude requests file operations under `/memories`, and your application runs every one against storage you control. That makes the storage safeguards your responsibility. Plan for three jobs:

- Track the size of each memory file.
- Cap how large a file can grow.
- Periodically delete memory files that haven't been accessed in a long time.

The first two address file size, and the third serves as memory expiration. All three belong in your own handler or infrastructure.